A museum cataloguer has a long list of object records and wants Claude to draft a caption for each. Her colleague, who writes the scripts, would rather hand the requests over together than send them one after another.

The Claude API offers the Message Batch for this, which is a batch of Message creation requests. A single Message is created with `POST /v1/messages`, where a structured list of input messages goes in and the model generates the next message in the conversation. A batch of such requests is sent to a separate endpoint:

```
POST /v1/messages/batches
```

The colleague prepares one Message creation request per object record and sends them as a batch with that call, which creates the Message Batch.